**Sandbox pods that never come up: where the reason is written**

If a self-hosted Claude Managed Agents sandbox on Kubernetes can connect to a destination that should be closed to it, it declines to start. The usual explanations are unenforced network policies, a rule of your own that lets traffic through, or a node-level DNS server answering at that address. To tell which applies, you need the address. Look in the logs of the sandbox pod's `worker` container, the one that runs the agent's shell and file tools, for `refusing to start: this pod can still reach`. The offending address is printed right after those words.